While testing a document review page, a QA engineer notices that feedback labeled "Line 3" also attaches to line 5, and that feedback labeled "Lines 17-24" does not reach line 24. Both results follow from the matching code in the document-critique template of the playground plugin, in Anthropic's claude-plugins-official GitHub repository:

```javascript
const suggestion = state.suggestions.find(s => {
  const match = s.lineRef.match(/Line[s]?\s*(\d+)/);
  if (match) {
    const targetLine = parseInt(match[1]);
    return Math.abs(targetLine - lineNum) <= 2; // fuzzy match nearby lines
  }
  return false;
});
```

Here `lineRef` is a suggestion's line reference and `lineNum` is the document line being checked. The regex `/Line[s]?\s*(\d+)/` captures only the first number, so "Lines 17-24" yields 17. The test `Math.abs(targetLine - lineNum) <= 2` is a fuzzy match that accepts any line within two lines of that number, so lines 15 to 19 match and line 24 does not.